For an audit, the developer of a radiology report assistant is mapping where patient data travels in requests to the Claude API. His first draft lists only the prompt text, and it overlooks uploads named things like `smith_jane_mri.pdf`.

The term to audit against is protected health information (PHI), which includes any individually identifiable health information. In the Claude API, PHI typically appears in three places:

* Message content, meaning both the prompts and Claude's responses.
* Attached files, such as images and PDFs.
* File names or metadata associated with message content.

His map should therefore include the drafted reports that Claude returns, the scan images and PDFs he attaches, and file names like the one above. Processing this data is what HIPAA readiness supports, with a signed Business Associate Agreement, a HIPAA-enabled organization and eligible features.